Only Team and Enterprise plans support GitHub Enterprise Server in Claude Code, so the signed-in account has to be part of such an organization. If starting a session stops at `Unable to get organization UUID`, Claude Code was unable to read a claude.ai organization from your credentials. Fix this by signing in as a member of your Team or Enterprise organization, using this command:

```text
/login
```